**Q: Our former employee joined a rival and we suspect she took know-how with her. What facts should I gather before running `/ip-legal:infringement-triage`?**

For a former-employee fact pattern, the infringement-triage skill in the ip-legal plugin of Anthropic's claude-for-legal repository has Claude examine a specific list: the new employer, overlapping work, the timing of the departure, documents taken and whether they were returned, access logs, recruiting channels, and assignment and invention-assignment agreements. Collecting material on those points gives the triage something to work with. One of the skill's own example invocations matches this situation:

```
/ip-legal:infringement-triage "former engineer took notes on our model architecture to a competitor — possible trade secret?"
```

The result is a set of flags for attorney review, not a finding of misappropriation.